Anthropic's eligibility list for Enterprise Frontier Safeguards (EFS) is confidential under the Agreement between the platform and Anthropic. Two limits follow from that status. The platform may use the list for checking customer eligibility and for nothing else. It may also share the list only inside its own organization, and only with the people who have to see it in order to carry out that eligibility work.